`${CLAUDE_PROJECT_DIR}` and `${CLAUDE_SESSION_ID}` are placeholders that a skill's body can contain for Claude Code to substitute. In a skill synced from a claude.ai account and used in a Claude Code terminal or VS Code session, they can reach Claude as literal text. The same holds for two other features of that skill's body, its `!` lines and its `@` file references, which can also arrive exactly as written.